**I assumed project memory was a Cowork-only thing. Does a plain Chat conversation get any of it?**

It does when the conversation is inside the project. In Claude Desktop on Claude for Government, a project's memory holds short notes that carry between sessions, such as preferences and decisions, and Chat conversations in that project can read it.

Suppose the memory for a project notes that reports should use a particular heading style. A Chat conversation you open within that project can read the note, so you don't have to restate the preference. Chat and Cowork also use the same list of projects, which means the project you pick in Chat is the same one you see in Cowork.